# Worked example: async tools and a custom tool policy with the Anthropic Terraform provider

A team manages an agent and its deployment with the Anthropic Terraform provider. It wants the agent to answer messages while tool calls are in progress, and it wants to state a policy for one custom tool. Version 0.2.0 (2026-12-15) added both settings.

**Check the models.** The API refuses to enable async tools if any model that the agent can use doesn't support them. The team reads the `anthropic_models` data source, where each item reports support as `capabilities.async_tools.supported`.

**Turn async tools on.** A new `anthropic_beta_deployment` defaults to `{ disabled = {} }`, so the team adds this line to the deployment:

```hcl
async_tools = { enabled = {} }
```

The agent can now keep working and respond to messages while its tool calls run.

**Set the custom tool's policy.** Custom tools on `anthropic_beta_agent` and `anthropic_beta_bedrock_agent` take a `permission_policy` just as toolsets do. The choices are `{ always_allow = {} }`, `{ always_ask = {} }` and `{ auto = {} }`. The team writes this on the tool:

```hcl
permission_policy = { always_ask = {} }
```

**Turn async tools off later.** Suppose a teammate deletes the `async_tools` line and expects the default to return. It does not, because removing the attribute keeps the current value and the deployment stays enabled. The change has to be written out:

```hcl
async_tools = { disabled = {} }
```